**Q: I couldn't be in Tokyo for Code with Claude: Extended on 11 June 2026. I assumed there was a livestream for remote viewers. Was there supposed to be one?**

No livestream was planned. Anthropic said ahead of the event that Code with Claude: Extended, its added day for independent developers and early-stage founders, would not be livestreamed. It did announce another way to see the content: the sessions would be recorded and made publicly available after the event. Under that plan, someone who was not in the room could watch the recordings later but could not follow the sessions live.